**Q: New to this. My repo isn't on GitHub, and `/ship` in Claude Code printed something about signing in. Did I break something?**

That is a sign-in message. `/ship` opens a pull request or merge request on GitLab, Bitbucket, and Azure DevOps as well as on GitHub, and on those three hosts it can print a message about signing in. Two openings to recognize are `Sign in to GitLab so` and `git gave Claude Code no sign-in for`.

Read the rest of the message. If it lists steps, follow them, since those steps are the fix for a sign-in message on GitLab, Bitbucket, or Azure DevOps.